**Why the Bedrock setup fetches Microsoft's certificate fingerprint**

Registering Microsoft Entra as an identity provider in AWS, a step in connecting the Claude Office add-in to Bedrock, involves computing a SHA-1 certificate fingerprint. The claude-for-msft-365-install setup guide explains that the API demands this value even though AWS checks major identity providers against a trust store of its own. To get it, the guide connects to `login.microsoftonline.com:443` with `openssl s_client`, sends the output to `openssl x509 -fingerprint -sha1 -noout`, and strips the label and colons with `cut -d= -f2 | tr -d ':'`. The result is the thumbprint given to `aws iam create-open-id-connect-provider`.